**Preflight checklist: running MCP tunnels `setup init` from an automation host**

Use this list before a script on a Docker Compose host, outside Kubernetes, provisions an MCP tunnel. MCP tunnels on Claude Platform are in research preview.

1. **The binary comes from the right image.** `setup` is part of the `mcp-proxy` image. Compose launches it as `docker compose run --rm setup <subcommand>`.
2. **The API base URL is supplied.** `setup init` requires the Claude API base URL. Pass `--api-url`, or let the command read `API_URL` from its environment.
3. **The tunnel ID is a deliberate choice.** `--tunnel-id` is optional and is the other flag with an environment equivalent, `TUNNEL_ID`. Check whether that variable holds a `tnl_...` value you intended.
4. **A destination is named.** The default `k8s-secret:mcp-tunnel` is auto-detected only when the command runs in a Kubernetes pod. On this host `--output` is mandatory, written as `dir:/path` for a directory or `k8s-secret:NAME` for a Kubernetes secret. The same rule applies to `setup renew-cert`.
5. **One identity token variable is set.** Authentication uses Workload Identity Federation, and the command takes its identity token from exactly one of `ANTHROPIC_IDENTITY_TOKEN_FILE` or `ANTHROPIC_IDENTITY_TOKEN`. If the host defines both, remove one. The federation rule and organization variables (`ANTHROPIC_FEDERATION_RULE_ID`, `ANTHROPIC_ORGANIZATION_ID`) belong in the environment as well.

A command that satisfies items 1 to 4, with `/path` standing for your directory:

```bash
docker compose run --rm setup init \
  --api-url="$API_URL" \
  --tunnel-id="$TUNNEL_ID" \
  --output=dir:/path
```